Nadia is building an audit view that shows each workspace's caps beneath the company-wide cap that they relate to. Her prototype matches rows by their display names, and after merging results from a dozen workspaces she has lost track of which row came from where.

The Claude API's List Workspace Rate Limits response supplies IDs for both links. On each WorkspaceRateLimit entry, `rate_limit_id` is the `id` of the organization's RateLimit entry that this workspace entry applies to, and `workspace_id` is the ID of the Workspace that it applies to. Both are strings.

Nadia joins `rate_limit_id` to the `id` of the organization's RateLimit entries that she has stored, and she groups merged rows by `workspace_id`. Since `GET /v1/organizations/workspaces/{workspace_id}/rate_limits` returns only groups with an override by default, she sets `include_inherited=true` when the view should also cover groups without one.